**Decision Guide: Can Subskill 2 Proceed?**

The Prior Authorization Review skill in Anthropic's anthropics/healthcare GitHub repository drafts prior authorization decisions for payer professionals to review and confirm. These questions follow Subskill 2 (Decision & Notification) through the points where its instructions to Claude set a condition.

**Is there an assessment to work from?** Subskill 2 depends on `waypoints/assessment.json`, the consolidated assessment from Subskill 1. Without it the subskill cannot go on, and the error-handling text that Claude is to show reads "Assessment file not found - Subskill 1 must be completed first. Return to main menu."

**Is the final decision an approval?** If so, it needs both an authorization number and validity dates, and approving without them is a listed mistake. The number must be unique and follow the proper format, since it is used for claims processing. Fake or improper formats are ruled out.

**Is the final decision a pend?** Pending a request means asking for further documentation rather than approving or denying it. The request should be actionable, which the skill defines by its content: the exact documents, the dates and the details that are needed.

**Did the files save?** When a write fails, Claude is to display "Cannot write decision files - Error: [message]". It then suggests checking disk space, write permissions and whether the output directories exist, and it asks the user whether to try again.